**Briefing: connectors, codes and the FHIR export in clinical-note-extract**

*Subject.* The clinical-note-extract skill, published in Anthropic's anthropics/healthcare GitHub repository, extracts values from clinical notes in four steps: define a schema, extract, validate, report. This briefing covers what the skill requires beforehand and how terminology results reach FHIR.

*What has to be in place.* Each schema field has the shape `{desc, finding?, check?}`, where `check` describes how the field is validated. A terminology check names a `via`, and the lookup goes to whichever connector answers to it. The skill's prerequisites are therefore set by the schema: one needs connectors for whatever `check.via` values it names.

*When a connector is unavailable.* Extraction is not blocked. The affected fields stay unvalidated, marked `code_status: "unvalidated"`, and they are named in the report.

*Where terminology results go.* A terminology check attaches `{code, code_status, display}` to a record. In the optional FHIR export, the field's `value` and the result of that check are combined into `Condition.code`, typed as a `CodeableConcept`:

```
{text: value, coding: [{system, code, display}]}
```

*How the export runs.* No model is called at this stage. The export operates on records that validation has already processed and converts them deterministically. The assertion axes that describe each finding (`presence`, `temporality` and `experiencer`) have direct FHIR mappings, so the conversion follows a fixed table.